A window-cleaning company in Paris wants a morning weather answer for its crews, and the developer needs a complete Python round trip with reasoning and one function.

Thinking with tool use on the Claude API takes two `client.messages.create` calls here. Both carry the same `model`, `max_tokens`, `thinking` and `tools`:

```python
import anthropic

client = anthropic.Anthropic()

weather_tool = {
    "name": "get_weather",
    "description": "Get the current weather for a location.",
    "input_schema": {
        "type": "object",
        "properties": {"location": {"type": "string", "description": "The city name."}},
        "required": ["location"],
    },
}
question = {"role": "user", "content": "What's the weather in Paris?"}

response = client.messages.create(
    model="claude-opus-5-6",
    max_tokens=16000,
    thinking={"type": "adaptive", "display": "summarized"},
    tools=[weather_tool],
    messages=[question],
)

tool_results = [
    {"type": "tool_result", "tool_use_id": block.id, "content": "Current temperature: 72°F"}
    for block in response.content
    if block.type == "tool_use"
]

continuation = client.messages.create(
    model="claude-opus-5-6",
    max_tokens=16000,
    thinking={"type": "adaptive", "display": "summarized"},
    tools=[weather_tool],
    messages=[
        question,
        {"role": "assistant", "content": response.content},
        {"role": "user", "content": tool_results},
    ],
)

for block in continuation.content:
    if block.type == "text":
        print(block.text)
```

In the first response, Claude Opus 5.6 calls `get_weather` and might think beforehand. That content goes back unchanged, `thinking` blocks included. The crews' answer comes from the `text` blocks of `continuation.content`.